The Microsoft Dataverse plugin, according to its listing on claude.com, lets a user operate Dataverse entirely through natural language. The listing names five kinds of work: building tables and forms, importing or generating data, querying and analyzing records, deploying solutions across environments, and managing the tenant. It says this coverage runs from initial setup to production deployment, and that the user does not need to toggle between multiple tools and skills along the way.